Say a team has built a new summarizer agent and wants its existing coordinator to start delegating to it. In the Claude Managed Agents beta, the session request has no place for a roster, so the work begins on the agent: the coordinator is updated first, and a session pointing at the coordinator is started afterward. The field edited in that update, at the top level of the coordinator's configuration, is `multiagent`.